A contractor is planning a migration on a client's laptop that has no Python installed, and he wonders whether the planning step will break at the end. With the code-modernization plugin for Claude Code, it should not. After writing the Modernization Brief, the phased plan that a steering committee approves, the `modernize-brief` command tells Claude to refresh the report with this script:

```
python3 "${CLAUDE_PLUGIN_ROOT}/scripts/build_report.py" $system
```

Here `$system` is the system name given to the command. The refresh is only a convenience. If the script fails, or if `python3` is missing, Claude's instruction is to mention that in a single line and carry on. On the contractor's machine, the instructions therefore call for a brief note about the missing `python3`, followed by the summary of the brief.